A tester who wants to sign in with a personal address or a webmail account cannot do so under a Red Team Access grant in Anthropic's Cyber Verification Program. The only accounts accepted at that access level are ones on the domain of the customer that holds the grant. This applies to every Approved User, meaning each person approved to use the access, and the rule is titled Organization Accounts.